# Code or Diagram: Choosing an Output from the Figma MCP Server

The Figma MCP server, offered as the Figma connector in the Claude marketplace, has a tagline that names two outputs: "Generate diagrams and better code from Figma context." This guide separates the two so that a user can match a task to the right one.

**When the goal is application code.** The marketplace listing says the server helps bring in Figma context and generate high-quality code aligned with the user's codebase and design intent. Code resources can be retrieved from either Figma Design or Figma Make files. The listing describes this path as a way to "turn your ideas into production apps."

**When the goal is a chart of a flow or plan.** The starting point is a Claude prompt, and the result is created in FigJam. The server can produce flow charts, Gantt charts or other diagrams there.

| Question | Code | Diagram |
|---|---|---|
| What is drawn on? | Figma context, including code resources from Design or Make files | A prompt in Claude |
| What results? | Code aligned with the codebase and design intent | A flow chart, Gantt chart or other diagram in FigJam |

A single connector covers both outputs. Its full set of nine tools, in alphabetical order, is `create_design_system_rules`, `generate_diagram`, `get_code_connect_map`, `get_design_context`, `get_figjam`, `get_metadata`, `get_screenshot`, `get_variable_defs` and `whoami`.